A home-brewing app throws away any answer that cites one particular recipe-scraping site, then asks again and hopes for better luck. The retries waste time, and the developer would rather the site never show up.

Claude's web search tool in the Messages API handles this with two optional lists. `blocked_domains` names domains whose results are never included, which matches the brewing app's need. `allowed_domains` works the other way around and includes results only from the domains listed.

```json
{
  "type": "web_search_20250305",
  "name": "web_search",
  "blocked_domains": ["untrustedsource.com"]
}
```

A request may carry one list or the other; sending both returns a 400 error. Write each entry as a bare domain without a scheme such as `https://`. A path is permitted, so `example.com/blog` is a valid entry alongside plain `example.com`.